**Four Ways an Eval Harness Can Mislead a Hill-Climb**

An eval harness is the code that runs a Claude-powered app against fixed cases, grades the outputs and reports a score. The `/claude-api hillclimb` workflow uses that score as its guide: run the eval, read the failures, change the app, run again. A harness that finishes without errors has shown that it runs, but not that its score can be trusted, so certain checks must pass before round 1. Climbing on a broken measurement is worse than not climbing at all, because the team "improves" an artifact, declares victory and ships nothing.

*The mechanism is disconnected.* A score may depend on a memory store the agent writes to, a tool it should call or a file it should read. A one-off probe shows that the mechanism works end-to-end: write a value and read it back through the path the eval itself uses, or confirm that the tool appears in the agent's tool list.

*The grader looks outside its fixture.* Every grader behind a gate must read the artifact the agent really writes. If host repo state, pre-seeded files or the wall clock can flip the verdict, the grader is measuring the environment and not the agent.

*The aggregate is wrong.* An aggregate field in a manifest should not be trusted. Mixups such as a sum in place of a mean produce phantom results that look exactly like a breakthrough, so the reported number is recomputed from the per-instance values in `results.jsonl`.

*A different model answered.* Your config states which model was requested, while the `model` field in the response states which one served the request. One smoke case, with `model` read from the response, settles the question. Silent server-side substitution invalidates every comparison between rounds.